The `documentation` skill in Anthropic's Engineering plugin closes with five numbered principles of technical writing. In order, they are "Write for the reader", "Start with the most useful information", "Show, don't tell", "Keep it current" and "Link, don't duplicate". They follow the skill's outlines of five document types.